Claude Managed Agents sessions fall outside batch processing. The Claude API's batch feature takes 50% off every token in a request, cache reads and writes included, in return for asynchronous results within 24 hours, but it is not available for Managed Agents sessions. A cost plan for an agent that runs as a Managed Agents session should leave that discount out, even when the work is unattended. The Batch Processing documentation lists current mechanics and availability.